Lift-ticket software at a ski resort ships through an agent, and the client code blocks on each slow deploy before sending anything else. The release note request waits in line behind it.

Async tools in Claude Managed Agents (beta, header `managed-agents-2026-04-01`) remove that wait, with no change to the tool's definition. In a session with async tools turned on, the Python client takes three steps. It starts the tool in the background on `agent.custom_tool_use`, sends a `user.message` meanwhile, and sends `user.custom_tool_result` when the work is done:

```python
def send_message(text: str) -> None:
    client.beta.sessions.events.send(
        session_id,
        events=[{"type": "user.message", "content": [{"type": "text", "text": text}]}],
    )


def deploy(call_id: str, tool_input: dict[str, object]) -> None:
    try:
        text, is_error = run_deploy(tool_input), False  # Your own code
    except Exception as error:
        text, is_error = f"Deploy failed: {error}", True
    client.beta.sessions.events.send(
        session_id,
        events=[
            {
                "type": "user.custom_tool_result",
                "custom_tool_use_id": call_id,
                "content": [{"type": "text", "text": text}],
                "is_error": is_error,
            },
        ],
    )

# Inside the event stream loop
case "agent.custom_tool_use" if event.name == "deploy":
    threading.Thread(target=deploy, args=(event.id, event.input)).start()
    send_message("While that runs, draft the release note.")
```

A failure still gets a result, because a call stays open until it has one. This code skips permission checks, so use it only with tools on `always_allow`, the default for custom tools created through the API.